A podcast-production tool saves transcripts under temporary names such as `tmp1.txt` and hands several to an agent. The developer would rather not invent a sandbox location for each, yet wants the agent to tell an interview transcript from the show notes.

In Claude Managed Agents (beta), a file resource is the entry that mounts an uploaded file in a session's sandbox, and its `mount_path` field is optional. Java and PHP call it `mountPath`; C# and Go call it `MountPath`. The uploaded file should still carry a descriptive name so that the agent can identify it. In Python:

```python
file = client.files.upload(file=Path("episode-12-interview.txt"))
resources = [{"type": "file", "file_id": file.id}]
```

With no `mount_path`, the file is placed at `/mnt/session/uploads/<file_id>`. Renaming `tmp1.txt` before the upload is the step this developer should add.